**Q: I've got a workbook with lots of tabs, and Claude for M365 bogs down when I ask it to clean up the whole thing. How should I word my requests?**

Narrow the scope and shrink the job. Give Claude for M365 only what the task needs by naming the sheet and range, for example "fix the date formats on the Orders sheet in C2:C500." Another option is to copy the sheets you need into a new workbook and work there. For large changes, split the job into smaller requests and ask for them one step at a time. Both habits reduce slowdowns, since Claude works inside Excel and waits for Office to finish each step.